# Validating a plugin marketplace before it reaches claude.ai

A plugin marketplace can be held in a GitHub repository and synchronized into claude.ai. The Plugins API offers a way to test that synchronization in advance: Validate Plugin Marketplace Repository, called as `POST /v1/organizations/plugin_marketplaces/validate_repository`. It tells you whether a marketplace in a public GitHub repository would synchronize, and it neither connects the marketplace nor stores it. When the marketplace directory is packaged as a `.zip`, the companion endpoint Validate Plugin Marketplace Archive is the one to call.

The answer covers three questions. Is `marketplace.json` well-formed? Which plugins would a synchronization skip, and for what reason? Which plugins carry warnings?

Plugins whose source lies outside the marketplace get special handling. Those sources are fetched from GitHub anonymously, so a private one shows up as not found or as needing a GitHub sign-in. A source on any host other than GitHub is not fetched during validation at all; the report notes that it will be checked when the marketplace actually synchronizes.

The response is a `PluginMarketplaceValidationReport`. It is a report rather than a stored object, which means that nothing in it can be retrieved later, and the call leaves no record on the Compliance API activity feed.

Access depends on the kind of organization. Only Claude Enterprise organizations can use the Plugins API, this endpoint included. Claude Platform (Claude Console) organizations cannot use it, and neither can organizations that have HIPAA readiness enabled.